A single recommendation, the first step for carrying it out, and a tripwire: these three items are what the final part of the answer contains, by the listing's own account, when a real decision is put to Genius Council. That plugin, credited to Lex from SigmaStudioz in the Claude marketplace on claude.com, draws on ten named problem-solving habits to reach its one call.